The value `2026-10-21` appears in the example request for Get Chat Project Usage, the beta Claude API endpoint that Claude Enterprise organizations call with a `read:analytics` API key:

```bash
curl https://api.anthropic.com/v1/organizations/analytics/apps/chat/projects \
    -H 'anthropic-version: 2026-10-21' \
    -H "Authorization: Bearer $ANTHROPIC_API_KEY"
```

It looks like a date, but it does not choose the day of activity to report, which is the job of the `date` query parameter. It is the value of a request header that may be omitted on this endpoint, named `anthropic-version`.